One short sentence went into the prompt, yet the first request from a pet-adoption search assistant showed thousands of input tokens. The developer had added only this entry to `tools`:

```json
{"type": "browser_toolset_20260801"}
```

That single entry declares the browser use tool, which gives Claude 27 member tools by default for working in a browser that the application runs. The tool follows standard tool use pricing, and declaring it with its default members adds roughly 6,600 input tokens to a request. The figure is about 6,670 tokens on Claude Sonnet 5 and about 6,610 on the other supported models. Those tokens pay for the member tool definitions and for the tool use system prompt. For cost planning, the developer should treat this as overhead on each request that declares the toolset, separate from the screenshots and page text returned later.